**Reading, marking, deleting and downloading a Zoom Phone fax**

Downloading a fax file from Zoom Phone takes both a fax log ID and a file ID, and the operation is called `Downloadfaxfile`:

```
GET /phone/fax/logs/{faxLogId}/file/{fileId}
```

Other work on an individual fax log needs only the log ID in the path. Its details come from `GetFaxLogDetails` (GET), its read status is changed by `UpdateFaxLogReadStatus` (PATCH), and it is removed by `DeleteFaxLog` (DELETE). The Zoom plugin's Phone API reference in anthropics/knowledge-work-plugins lists those three on `/phone/fax/logs/{faxLogId}`.